A crash while a custom tool is running leads to two different outcomes, depending on how a Claude Managed Agents Python client was written. The simple streaming loop has no handling for restarts or dropped streams and does not recover. A client that derives call state from the session's own events can resume, and it runs the unfinished tool a second time. The second behavior is that of the reference custom tool loop, so tools used with it must be written so that a repeat execution is harmless.